`mailchimp-audience-architecture`, a skill in the Claude marketplace plugin Mailchimp Skills – Automations.app, designs Mailchimp audiences, tags, groups and merge fields. It applies to a new setup or to a consolidation. The plugin's listing adds guidance on when to pick it: "Choose this for durable contact organization rather than a one-off target list."